A Claude Platform workspace drops off Enterprise Frontier Safeguards (EFS, in beta) when the organization stops using its own bucket, although changing the bucket is allowed. Teams should plan each bucket for a single Anthropic organization. They should also expect that Access Transparency, the record of Anthropic personnel access to covered data, can come on for good. These conditions describe customer-owned storage, a partly reversible step in EFS setup.